`items.limits` is the list of limiter values for a rate-limit group in the `anthropic_rate_limits` data source of the Anthropic Terraform provider (public beta). Each element has two read-only attributes. `type` is a string that names the limiter type, for example `requests_per_minute` or `input_tokens_per_minute_cache_aware`. `value` is a number holding the configured limit for that limiter type.

```hcl
data "anthropic_rate_limits" "all" {}

output "limiter_types" {
  value = data.anthropic_rate_limits.all.items[0].limits[*].type
}
```